The Enterprise-Managed Authorization extension is the fit for several Model Context Protocol (MCP) deployments. Use it when deploying MCP in a corporate environment where IT manages access to all business applications. It also applies when organizational access policies must be enforced, so that only authorized employees access specific MCP servers. A third case is centralized access control, where access to MCP servers is added or revoked from a single admin console.